**Escalating to Claude Opus 5.6 and coming back**

Consider an agent that runs on Claude Sonnet 5.6, hands a hard step to Claude Opus 5.6, then resumes. Claude Opus 5.6 can use the earlier reasoning, and it's the only other model that can. On the return trip, Claude Sonnet 5.6 reads its own blocks again but not those from Claude Opus 5.6, because it accepts reasoning only from Sonnet, Opus and Haiku models at version 5.5 or earlier. The Messages API drops unreadable thinking blocks unbilled. These are the reasoning carryover rules for model switches.